**What's bundled in the Oxylabs plugin for Claude, and what host does it talk to?**

Three items come with the Oxylabs Web API plugin in the Claude marketplace. One is a connection, itself named Oxylabs Web API, which connects to `mcp.oxylabs.io`. The other two are components called `oxylabs-web-api` and `oxylabs-web-research`. The first of those searches the live web and reads web pages through the Oxylabs Web API, while the second answers a question from live web sources with citations. So the host to know is `mcp.oxylabs.io`, and the two hyphenated names are the components that put the Oxylabs Web API to work.